# Design note: cross-session memory with one tool and one hook

**Scope.** This note covers how the Agent SDK workshop's company-briefing demo, built on the Claude Agent SDK for Python, remembers user preferences between sessions.

**Design.** Memory is split into a write path and a read path, and each uses a different SDK primitive. A tool is something that the model chooses to call. A hook is a Python callback that fires on an SDK lifecycle event with no decision from the model, which is unaware of it. Choosing what to remember is a judgment, so writing is a tool. Supplying remembered context should happen automatically, so reading is a hook.

**Write path.** The memory tools follow the usual `@tool` pattern and are added to the options that go into `ClaudeAgentOptions`:

```python
mcp_servers["memory"] = make_memory_server()
allowed_tools.extend(["mcp__memory__save_memory", "mcp__memory__list_memories"])
```

With these in place, the agent can persist a note by calling `save_memory(category, note)`.

**Read path.** The hook is an async function wrapped in `HookMatcher` and registered through the `hooks` option:

```python
hooks = {"UserPromptSubmit": [memory_hook]}
```

`UserPromptSubmit` fires each time a user message is about to go to the model. The demo's hook reads the stored memories and hands them to the SDK in this shape:

```python
return {
    "hookSpecificOutput": {
        "hookEventName": "UserPromptSubmit",
        "additionalContext": "MEMORIES FROM PREVIOUS SESSIONS:\n- [preferences] User prefers bullet points...",
    }
}
```

**Effect.** Before the message leaves, the SDK merges `additionalContext` into the system context. The model therefore receives earlier preferences as though the user had stated them in the current session, without making a tool call to fetch them.